Enterprise plan membership and access to the analytics dashboard are the two conditions to confirm when Claude's Analytics area shows no place to ask usage questions. Both are required for the Analytics Chat tab. An admin who has verified the plan and the access, yet finds the tab absent, should reach out to the organization's Anthropic account team.